**Token counts per grading round in Claude Managed Agents: available?**

Yes. Look at `usage` on the `span.outcome_evaluation_end` event, which Managed Agents (beta) emits when the grader finishes scoring an iteration of an outcome against its rubric. The object has four fields: `input_tokens`, `output_tokens`, `cache_creation_input_tokens` and `cache_read_input_tokens`.

```json
"usage": {
  "input_tokens": 2400,
  "output_tokens": 350,
  "cache_creation_input_tokens": 0,
  "cache_read_input_tokens": 1800
}
```

The same event carries `outcome_id` and the 0-indexed `iteration`, so you can file each set of counts under its outcome and round. It arrives on the standard session event stream, through `sessions.events.stream` or `sessions.events.list`.